A school district's systems administrator switched a Slack channel's version setting to **Inherit**, hoping to stop Claude from posting a notice that the legacy Claude in Slack bot is retired effective October 5, 2026. Teachers report that the notice still shows up in place of answers.

**Inherit** helps only when the level above is right: it works when the workspace, or the **Slack** page above the workspace, is set to **New**. To clear the notice in Claude Tag:

1. Go to `claude.ai/admin-settings/claude-tag`.
2. Open the channel's page, select the **Advanced** tab, and check **Claude Tag version**.
3. Check the same setting on the **Advanced** tab of the workspace's page.
4. Set it to **New**.

The notice comes from a value of **Legacy (disabled)** on the channel or the workspace. After the change, the next mention in that channel gets a reply from Claude.